**Add Workspace To Service Account (Claude API, beta)**

Add Workspace To Service Account is a method in the beta organization part of the Claude API. It adds a service account to a workspace and assigns it the `workspace_role` given in the request. The method is a POST request:

```
POST /v1/organizations/service_accounts/{service_account_id}/workspaces
```

The one path parameter, `service_account_id`, is a string holding the ID of the service account that is being added. The call requires an OAuth access token with the `org:admin` scope, and Admin API keys are not accepted.